**Does my Admin API key work for archiving a federation issuer?**

*I have an Admin API key for our org, so I assumed that covers this. Can I use it to archive a workload identity federation issuer?*

No. The Claude API's beta Archive Federation Issuer endpoint, `POST /v1/organizations/federation_issuers/{federation_issuer_id}/archive`, does not accept Admin API keys. It requires an OAuth access token carrying the `org:admin` scope, and there are two ways to get one. The first is to log in with `ant`:

```bash
ant auth login --scope org:admin
```

The second is to obtain the token through a workload identity federation rule. Send whichever token you get in the `Authorization: Bearer` header.